**Our Skills are called `Invoice_Tools` and `anthropic-reports`. Will those names work?** *We follow our repo's folder style, and I figured any readable label was fine for an Agent Skill.*

Neither one is valid. The `name` field in the YAML frontmatter of an Agent Skill's `SKILL.md` accepts three kinds of characters only: lowercase letters, numbers and hyphens. `Invoice_Tools` fails twice, once for the capital letters and once for the underscore.

`anthropic-reports` uses legal characters but contains a reserved word. Two words are reserved, `anthropic` and `claude`, and a Skill name cannot include either of them.

Names such as `processing-invoices` and `writing-reports` satisfy both rules. Keep the name within the 64-character maximum as well, and leave XML tags out of it.